**A command newly auto-allowed in Claude Code's acceptEdits mode**

Claude Code's acceptEdits mode has a set of commands that are allowed automatically. That set grew on September 19, 2025, with the release of version 1.0.117. From then on, a user working in acceptEdits mode had one more command permitted automatically when Claude ran it, and that command was `sed`.